A data analyst worked through Anthropic's Python tutorial on teaching Claude her team's methods, and three practice uploads now sit in her workspace. She wants them gone but would like to see the list before anything disappears.

Her uploads are custom skills, packages of expertise that teach Claude an organization's workflows. The Claude Cookbook notebook "Building Custom Skills for Claude", published October 15, 2025, defines a cleanup helper, `review_and_cleanup_skills(client, dry_run=True)`. It defaults to a dry run, which prints what would be deleted and removes nothing.

```python
# Preview only
cleanup_summary = review_and_cleanup_skills(client, dry_run=True)

# Permanent removal
review_and_cleanup_skills(client, dry_run=False)
```

With `dry_run=False`, the function calls another notebook helper, `delete_skill(client, skill["skill_id"])`, for each skill on its list, and the removal is permanent. It then reports how many deletions succeeded. Here `client` is an `Anthropic` client from the Python SDK.